Molecule diagrams from a Claude chemistry tutor used to show a "> Render" button in the eval report. After the developer began attaching a screenshot of each diagram to the same reply, the button disappeared.

That is intended behavior in the claude-api skill's full eval viewer. Fenced `html`, `svg` and `json` blocks inside an assistant turn's `content` get the "> Render" toggle automatically, but the viewer suppresses it on any turn that already has attachments.

The skill's rule is one slot per artifact. The output goes into `Turn.attachments` once, with no duplicate screenshot file and no reliance on a fenced block in the response text. The fix is to drop the screenshot and attach the SVG itself:

```json
{"role":"assistant","content":"...","attachments":[{"kind":"svg","ref":"baseline/out/case_3.svg"}]}
```

The full viewer draws it inline. The lite report renders no artifacts.